Project, location and workspace ID are the three values that go into the base URL of a workspace request to Claude Models on Google Cloud (Anthropic managed). Such a request also needs Google credentials. One SDK component covers both needs by looking up the credentials and putting the URL together from those three values. In the Python and TypeScript SDKs it is called `AnthropicGoogleCloud`, and it currently has beta status.